**Most of Claude Managed Agents worked for me without any sign-up. Is any part of it gated, and how would I get in?**

Two features are gated: MCP tunnels and dreaming. Claude Managed Agents as a whole is in beta, and cloud or self-hosted sandboxes are usable without applying, as long as your organization doesn't have HIPAA readiness enabled. MCP tunnels and dreaming sit inside that beta as a more limited research preview, so they have to be enabled separately.

To get them turned on, request access to the research preview through the form at https://claude.com/form/claude-managed-agents. Your credentials and the `managed-agents-2026-04-01` beta header cover the general beta, but they don't replace that request.